**Parsing Claude's JSON moderation response in Python**

`json.loads(text_block.text)` converts Claude's moderation reply into a dictionary, where `text_block` is the first block of type `"text"` in `response.content`. The `response` object comes from `client.messages.create` in the Python SDK, called with a prompt that requests only JSON. The code reads `assessment["violation"]` first. Categories and explanation are fetched only when that value is true, and otherwise default to `[]` and `None`.

```python
import json

text_block = next(block for block in response.content if block.type == "text")
assessment = json.loads(text_block.text)

contains_violation = assessment["violation"]
violated_categories = assessment.get("categories", []) if contains_violation else []
explanation = assessment.get("explanation") if contains_violation else None
```